An organization owner in Claude for Government who wants one directory group to rank above another can't make that change, because the ranking cannot be reordered at the organization level. The ranking determines which group's Config settings apply to someone with multiple group memberships. Changing it is a job for a tenant administrator, who sets the priority order on the **Identity and access** page.